**Which Zoom event to attach a task to**

Starting a recording or sending notifications fits the moment a Zoom meeting begins, so the partner-built Zoom plugin's meeting-lifecycle example suggests those tasks under `meeting.started`. Analytics processing and recording downloads are suggested under `meeting.ended`. Downloading the recording also appears under `recording.completed`, with `recording-pipeline.md` named as the place that covers it. These suggestions are comments inside the example's Express.js webhook handler:

```javascript
case 'recording.completed':
  console.log(`Recording ready: ${payload.object.topic}`);
  // Download recording (see recording-pipeline.md)
  break;
```